The IND Process category in the clinical-trial-protocol skill's drug/biologics table, from Anthropic's anthropics/healthcare repository, holds six FDA resources on Investigational New Drug applications. They are 21 CFR 312, an IND overview, IND content and format for preparing a submission, IND safety reporting requirements, sponsor-investigator INDs (academic or investigator INDs), and guidance on determining when an IND is required. The CBER INDs entry, which provides biologics IND guidance, is listed separately under the BLA (Biologics License Application) pathway.